**Got a `request_uri` back from auth.claude.com. Now what, and how long is it good for?**

Redirect the customer's browser to `https://auth.claude.com/oauth/authorize`, with two query parameters: your app's `client_id` and the `request_uri`. In Python, where `response` is the reply to your pushed authorization request (the POST that sends the approval's details from your back end):

```python
from urllib.parse import urlencode

query = {"client_id": CLIENT_ID, "request_uri": response.json()["request_uri"]}
approval_url = f"https://auth.claude.com/oauth/authorize?{urlencode(query)}"
```

`CLIENT_ID` is the client ID from your app's page in the Claude Console. In Linked billing, a Claude Platform beta, the `request_uri` is single-use and expires after 10 minutes. A customer who clicks the link button a second time needs a fresh one, so send a new pushed authorization request for each click.